**`"<name>@synced" is loaded from your claude.ai account but meets a marketplace dependency only for other claude.ai plugins`**

Claude Code can include this text inside its `is not installed` dependency message. The dependency names a marketplace, and a plugin of the same name is loaded from your claude.ai account. Because the plugin declaring the dependency doesn't load from claude.ai, the claude.ai plugin doesn't meet it. Install the dependency from its marketplace in your shell, after which the marketplace copy loads instead of the claude.ai one:

```shell
claude plugin install <dep>@<marketplace>
```